A Datadog customer's metrics, traces, logs and other telemetry already live in that customer's Datadog environment. The same environment is where everything runs for the company's AI observability product on the Claude Marketplace, Datadog Agent Observability. The answer to the question of where the product operates is thus the customer's existing Datadog environment, next to the telemetry already there.